**Q: In the web Zoom Video SDK I can grab the media stream right after init and join later, right?**

No. The Session Join Pattern example in the partner-built Zoom plugin for Claude (in Anthropic's knowledge-work-plugins repository) gets the stream only after joining, and its comment says so in capitals: "ONLY AFTER JOIN!". The six steps run in this order: create the client, initialize it, join the session, get the stream, set up event listeners, and read the current user.

```javascript
client = ZoomVideo.createClient();                                         // 1
await client.init(config.language, config.dependentAssets, config.options); // 2
await client.join(topic, signature, userName, password);                   // 3
stream = client.getMediaStream();                                          // 4
setupEventListeners();                                                     // 5
const currentUser = client.getCurrentUserInfo();                           // 6
```

Here `config` holds the init settings, and `setupEventListeners()` is the example's own function for registering `client.on(...)` handlers.